Claude for Nonprofits verifies an organization's nonprofit status in one of two ways, depending on the plan. Team plan customers, with up to 150 seats, complete a quick verification of about 2–3 minutes through Goodstack, Anthropic's partner. Once approved, they get an email to finish setup with the discount already applied. Enterprise customers are verified directly by Anthropic's nonprofit sales team during the sales process.